A consultant reuses one Claude spending report across several client companies, and her template puts a dollar sign in front of every figure. To label numbers correctly for each client, she should read the `currency` field that List Effective Spend Limits (`GET /v1/organizations/spend_limits/effective`) puts on every row. This beta Claude API endpoint serves Claude Enterprise organizations and not Claude Console organizations. `currency` holds the ISO 4217 code of the organization's billing currency, for example `"USD"`, and it is the unit for two fields: `amount`, the effective limit, and `period_to_date_spend`, the spend so far in the period. Both are expressed in that currency's minor unit, which is cents in the case of USD, so the template should convert and label them according to `currency`.